An aquarium-stocking advisor sends Claude Opus 4.5 requests that omit the `thinking` parameter, which leaves thinking off on this model. The developer wants it to weigh tank size and fish temperament before recommending species, and has drafted: "Think hard about compatibility, and keep thinking until sure."

The verb deserves a second look. With thinking disabled, Claude Opus 4.5 is particularly sensitive to the word "think" and its variants. Alternatives worth trying are "consider," "evaluate," and "reason through."

The rest of chain-of-thought prompting, asking Claude to work through the problem first and put the result in `<answer>` tags for extraction, still applies:

```text
Evaluate the tank size and each species' temperament. Reason through compatibility,
then put the recommended stock list in <answer> tags.
```

Adaptive thinking is not an option on Claude Opus 4.5, since Claude 4.5 and earlier models support only extended thinking.